Priya, an IT administrator at an engineering firm, is hunting for a setting that makes old Claude chats on staff laptops disappear after a set time. She assumed the retention period already configured for her organization would cover them.

It does not. Claude for M365 stores this data on each user's device and does not inherit the organization's custom data retention settings. It offers no administrator-configurable retention window either. Apart from the sensitivity label list, nothing expires by age. Conversations are limited by count: each chat history store keeps the 50 most recent per user, per organization, per Office app.

If policy requires a retention limit on this data, the practical control is the device profile lifecycle, not a setting in the add-in. Priya can use roaming-profile cleanup or reimaging.